**Design note: planning tasks around the limits of Claude's Google connectors**

Claude's Google Workspace connectors cover Gmail, Google Calendar, Google Drive, and live editing of Google Docs, Sheets, and Slides. A task built on them goes more smoothly when it accounts for the current limitations.

*What Claude can't read.* In Gmail, an attachment's metadata is available but its content is not directly accessible, so a request to summarize an emailed attachment cannot rely on the Gmail connector alone. In Google Docs, images are invisible to Claude, while comments and suggestions are visible. Information that exists only inside a picture won't inform Claude's answer.

*What Claude can't produce.* Charts cannot be added to Google Slides by Claude. Other Slides edits are possible, though they may not appear live in the pane beside the chat.

*How much can go in.* A chat may include multiple Google Drive files for broader context. The constraint is the conversation's context window, which the documents must fit inside.

*How searches behave.* Certain advanced Gmail filters may be unsupported, and a large mailbox can make performance vary. Across the connectors, a complex query may take multiple API calls to Google, and Google's API quotas impose rate limits on those calls.

Taken together, a request such as "find the budget emails and build a Slides deck with a chart from the attached spreadsheet" meets two limits at once: Claude can't directly open the Gmail attachment, and it can't insert the chart.